**Q: Does `disableAllHooks` in Claude Code switch off mods too, or just the hooks written in settings files?**

Mods are covered as well. A mod is a plugin whose code registers hooks, and which mods stop depends on where `disableAllHooks` is `true`. Set in managed settings, it stops the mods in every installed plugin, and that includes your organization's own. Set in any other settings file, it stops the mods you installed while your organization's mods carry on.

In both cases the mods built into Claude Code keep running. Every built-in mod has its own switch, so use that switch when you need one of them off.